In an incident thread in Slack, an on-call developer for a ticket-booking site posts a reply that Claude Tag refuses under company policy. She restarts Claude right away, yet the fresh session is denied as well.

Her company uses Inference hooks, the Claude Enterprise feature that has an organization-run AI security server allow or deny governed prompts before inference. With Claude Tag, the order of recovery steps matters, because a new session rereads the messages that are still in Slack.

First she edits the denied message. Since hers is a reply, she can delete it instead. Then she sends this command on its own:

```
@Claude !restart
```

The command goes wherever Claude was answering. For her that is the incident thread, and if Claude had been answering at the channel's top level, she would send it there.